**Q: What does Claude remember in a redesigned project? I like short updates and few interruptions, so can I tell it that?**

You can. In the redesigned Claude projects that entered beta in Claude Code on September 17, 2026, Claude remembers both project details and your working and communication style. Anthropic's examples of details are that the release moved to Friday, why the export was dropped, and whom to check in with before touching the billing service. On style, you can ask Claude to adjust how often it checks in, how frequently it starts new threads (the sessions that do the work), or how detailed to make each update.